**The `export-data` command in `claude-for-msft-365-install`**

`export-data` is a command file in the `claude-for-msft-365-install` plugin, which lives in Anthropic's anthropics/financial-services repository on GitHub. It explains how to export a copy of a user's Claude Office add-in chat history, skills, MCP registrations and settings before a machine is rebuilt. The add-in keeps its chat history, uploaded skills, MCP registrations, memory and settings in browser storage on the user's own machine. Anthropic does not back this data up, and it cannot restore the data into the add-in.